`PROXY_IMAGE` and `TUNNEL_CLIENT_IMAGE` are the two variables that point a Docker Compose deployment of the Claude Enterprise MCP tunnel stack at images in your own private registry. Set both in the `.env` file. Doing so is the last step of the private registry procedure, after you verify the release at the public addresses and copy it by digest with a tool such as `crane copy`.